A platform engineer supports two product teams that both use Claude on Google Cloud, one through the Anthropic managed route and one through the Google managed route. Both teams want to measure prompts before sending them, and she expects to write two separate sign-in steps.

One step covers both. Claude's Token Count API, which counts a Message's input tokens without creating it, uses the same authentication header on each route:

```bash
-H "Authorization: Bearer $(gcloud auth application-default print-access-token)"
```

Anthropic's example URLs for the two routes also both contain `locations/global`. The addresses differ elsewhere. The Anthropic managed route uses the host `claude.googleapis.com` and ends in `/invoke/v1/messages/count_tokens`, while the Google managed route uses `aiplatform.googleapis.com` and ends in `count-tokens:rawPredict`. She writes one function that fetches the gcloud access token and keeps a separate URL for each team.